**My MCP server works when I add it to Claude by URL. Will it behave differently once it's published in the directory? I assumed listed connectors run on a different stack.**

They mostly share one. A custom connector (an MCP server added to Claude by its URL) uses the same runtime as a connector from the Connectors directory. The exceptions involve three areas: MCP Apps, file transfers, and skill scanning. Two other kinds of features can also differ: those that read your directory listing, and those that aren't available to every organization. Apart from those, what works as a custom connector will work after publication, so your results from custom-connector testing carry over to the published connector.